An employed contributor to claude-code-playground whose employer holds rights to intellectual property that includes the contributions must be able to vouch for one of three arrangements. The employer may have given permission to contribute on its behalf, may have waived its rights for those contributions, or may have executed a separate Corporate CLA (Contributor License Agreement) with Anthropic, PBC. Every contributor also represents being legally entitled to grant the license. These representations make up Section 4, titled Legal Entitlement, of the Individual Contributor License Agreement v2.2.